**`cache_control`: where it goes in a Claude API request**

The `cache_control` field marks the end of the text that Claude API prompt caching stores. Using it takes three steps:

1. Place the instructions and documents that you send every time at the start of the request.
2. Add `cache_control` to the last block you want cached.
3. Put anything that changes, such as the customer's question, at the end, after the marked block.

The API then caches the request from its start through the marked block.